A developer carrying Model Context Protocol (MCP) traffic over a TCP connection, a Unix domain socket or another reliable two-way byte stream does not need to design new framing. What has to be replaced is the subprocess behavior, namely launching the server, `stderr`, closing the stream to shut down, and restarting the process. For everything else, specification version 2026-07-28 says such a custom transport SHOULD adopt the message rules and the one-JSON-RPC-message-per-line, newline-delimited format of the stdio transport.